Someone who believes that a Claude output, or a piece of shared Claude content, breaks local law or Anthropic's usage policies can ask for it to be removed or restricted. The first question is whether the complaint is a copyright or trademark dispute, because those follow their own instructions from Anthropic. For a suspected policy or legal violation otherwise, and for content of any type, the place to submit it is Anthropic's reporting form.